A deal team has a seller's long list of costs labeled "one-time", several of which show up year after year. The team lead must choose which earnings figure to recommend. The datapack-builder skill in the investment-banking plugin of Anthropic's financial-services GitHub repository distinguishes two ways of normalizing EBITDA (earnings before interest, taxes, depreciation and amortization).

The Management Case includes all adjustments management proposes and accepts the company's definition of "non-recurring". Its adjustments are more aggressive, and it is used for understanding management's view. The Base Case, which the skill recommends for investment decisions, includes only clearly non-recurring items, applies higher scrutiny to recurring "one-time" charges and excludes speculative adjustments. The skill describes it as more conservative and defensible to an investment committee.